The owner of a chord-finder app for iPhone believes the app has been compromised and wants to "pause" its Claude access for a day or two, then switch it back on.

Stopping it is possible, but pausing that way is not. The app uses App Attest, which gives genuine iOS and macOS installations short-lived tokens for the Claude API, and it is registered as an app integration in the Claude Console. Revoking that integration is how to stop a compromised or retired app: the integration's outstanding tokens are revoked, and devices can no longer request new ones.

Revocation is permanent and covers every bundle ID in the integration. To restore access, the owner creates a new app integration and updates the app to pass the new client ID to `.appAttest(clientID:)` in the Claude for Foundation Models Swift package (beta, requiring the OS 27 betas).